**How does an agent in Claude Managed Agents actually start its scripts once async tools are on? Do I have to register something for that, and does it show up in usage?**

The server supplies it. Async tools is the session setting in Claude Managed Agents (beta) that lets the agent keep working while tool calls run, making those calls from short scripts that it writes. In such a session, the agent uses two server-provided tools: one starts scripts, and the other waits.

Usage does reflect them. Both tool definitions count toward the input tokens of each model request, so they are a recurring item in your token usage and not a one-time charge at session creation.